**Checking that scVI converged without overfitting**

Convergence without overfitting is what the training curves of an scVI model should show, according to the scvi-tools skill in Anthropic's bio-research plugin. Its reference on single-cell RNA-seq integration checks this by drawing two lines on one matplotlib axis, labeled "Train" and "Validation", with epoch on the x-axis and ELBO on the y-axis. The two series come from the model's `history` under the keys `elbo_train` and `elbo_validation`.

```python
fig, ax = plt.subplots()
ax.plot(model.history["elbo_train"], label="Train")
ax.plot(model.history["elbo_validation"], label="Validation")
```